# How to Prepare an MCP Member Nomination

Member is a role on the Model Context Protocol (MCP) contributor ladder, defined in SEP-2148 (a Final Process proposal created 2026-01-15 and kept as a record of the design as accepted). Its implementation plan called for nomination issue templates in `.github/ISSUE_TEMPLATE/`, along with adding the ladder at `docs/community/contributor-ladder.mdx` and changing the `MAINTAINERS.md` format to show role distinctions. The Member checklist reads:

```
**Nominee:** [GitHub handle]
**Sponsors:** [GitHub handles]
  - **Organizations represented:** [Must be 2+ different orgs among sponsors]

**Contributions:**
- [ ] Link to merged PR(s)
- [ ] Link to issues filed/triaged
- [ ] Link to discussions participated in
- [ ] Duration of participation: [X months]

**Sponsor Attestations:**
Sponsors confirm
- [ ] Sponsors confirm nominee demonstrates community values
- [ ] Sponsors confirm nominee demonstrates sustained engagement
```

1. **Line up sponsors from at least two organizations.** The rule guards against organizational capture of the contributor base, shows that the nominee is recognized beyond their employer, and keeps varied perspectives in the decision.
2. **Collect links.** Gather merged pull requests, issues filed or triaged, and discussions the nominee joined.
3. **State the duration** of participation in months.
4. **Get both attestations.** Sponsors vouch for community values and for sustained engagement.
5. **Turn on two-factor authentication.** The checklist has no box for it, but SEP-2148 requires it of Members.

Two-factor authentication and multi-organization sponsorship are two of the four security measures in SEP-2148. The others are graduated privilege escalation with timeline requirements and security onboarding for Maintainers.